A quality-assurance tester at an online bookshop has to try out the new payment page before launch. She needs to get a practice environment ready, and she also needs pretend accounts and ideas for particular test cases. Two commands in the PayPal plugin for Claude sound alike to her, and she wants to know which does what.

The plugin's listing in the claude.com marketplace separates them. Both concern the PayPal sandbox, the environment used for testing.

```
/sandbox
/test-accounts
```

`/sandbox` shows PayPal sandbox setup, credentials and developer dashboard resources, so it answers her first need. `/test-accounts` shows PayPal sandbox test accounts and scenario-specific testing tips, which covers the second. She runs `/sandbox` when the question is about setup or credentials, and `/test-accounts` when it is about which account to use or how to test a given scenario.